**Before and after: turning a chat-style kickoff into an outcome**

A Python service starts Claude Managed Agents sessions by sending a message, and one of its jobs has grown into producing a single report. This refactor changes the kickoff event and leaves the delivery method alone.

*Before.* A `user.message` event wraps its text in a list of content blocks:

```python
client.beta.sessions.events.send(
    session_id=session.id,
    events=[
        {
            "type": "user.message",
            "content": [{"type": "text", "text": "Review the auth module"}],
        }
    ],
)
```

The session's event stream should already be open when this call runs, since a stream delivers only the events that occur after it opens.

*After.* For a job with one checkable deliverable, such as an artifact, a report or a PR, the default kickoff is `user.define_outcome`:

```python
client.beta.sessions.events.send(
    session_id=session.id,
    events=[
        {
            "type": "user.define_outcome",
            "description": "Write a competitor-pricing report as report.md",
            "rubric": {"type": "text", "content": STARTER_RUBRIC},
            "max_iterations": 5,
        }
    ],
)
```

`STARTER_RUBRIC` stands for a string of grading criteria that the service defines.

*What stayed.* Both versions call `client.beta.sessions.events.send` with a `session_id` and an `events` list. Each item is a dict, and its `type` says which event it is.

*What moved.* The task text left the `content` blocks and became `description`. A `rubric` of type `text` joined it, along with the optional `max_iterations`.

*What to delete.* The old message goes away entirely. Keeping it as an introduction to the outcome would send both kickoff events, and a session takes one or the other, never the pair.